To have misspelled words underlined in Claude Code's prompt input, install a spell checker on your own and then configure the `spellcheck` setting, which uses it. Two locations are valid for the key: your user file at `~/.claude/settings.json` and your organization's managed settings. Project settings and local settings fall outside its scope.